A lead engineer at a logistics firm, Tomasz, worries that asking an assistant for a small repair will turn into a rewrite of half a module. He wants written instructions that keep repairs narrow and easy to review.

The example `/quick-fix` command in the command-development skill of Anthropic's plugin-dev plugin for Claude Code sets such limits. A slash command's body is written as instructions for Claude, and this one gives four steps and four constraints:

```markdown
**Approach:**
1. Identify the issue
2. Find relevant code
3. Propose fix
4. Explain solution

Focus on:
- Simple, direct solution
- Minimal changes
- Following existing patterns
- No breaking changes

Provide code changes with file paths and line numbers.
```

The constraints address Tomasz's concern directly, since they ask for minimal changes, existing patterns and nothing breaking. The closing line asks for file paths and line numbers, so he can locate each proposed change.